An insurance-claims team designs a hierarchy: a top agent hands each region to a regional manager agent, which then passes files to its own helpers. Claude Managed Agents (beta) doesn't allow the middle layer. An agent with `multiagent` set, of either type, can't be placed on another agent's roster, the set of agents a coordinator delegates to. Nor can it be listed in another agent's `workflows.predefined_agents`, the agents available to dynamic workflow runs. Since each regional manager would need a `multiagent` block to direct helpers, it can't also serve under the top agent. The team can flatten the design. One coordinator holds the `multiagent` block, and the regional specialists are agents without `multiagent`, added to its roster or to `workflows.predefined_agents`. For hundreds of claim files, a workflow run handles the volume better than a roster.